**Picking who runs the agent loop**

Suppose an agent task may last hours, call many tools, hold state, produce files and need to pick up again after the network drops. Hosting that loop on your own server is a poor fit, and the better option is to delegate it to a managed agent on Claude Platform, where Anthropic's infrastructure runs it. If full control matters most, the answer reverses: write the loop yourself, with your own while loop, your own switch on stop reasons and your own tool executions.